Comment moderation on a cycling forum uses two tiers: a Claude Haiku model screens every post and a Claude Sonnet model reviews the flagged ones. The developer wants to pick the processing location for both tiers and needs to know which versions allow it.

The control is data residency, set with `inference_geo` (`"us"` or `"global"`). For the review tier, Claude Sonnet 5.6, Sonnet 5.5, Sonnet 5 and Sonnet 4.6 all support it. For the screening tier the choice is Claude Haiku 5.5, the only Haiku model listed. All five are available on the Claude API, Claude Platform on AWS and Claude Models on Google Cloud (Anthropic managed).

Choosing `"us"` costs 1.1x the standard rate on these models. On Claude Haiku 5.5, that multiplier also applies to the higher prices for prompts over 100,000 tokens.